An agent that calls one API host, uses MCP servers and installs packages needs exactly that much network access and no more. Claude Managed Agents (beta) recommends expressing such needs in the cloud environment as a named list of hosts, reviewed on a regular basis. The mode is `limited` and the list is `allowed_hosts`, shown in this Python `config` entry:

```python
"networking": {
    "type": "limited",
    "allowed_hosts": ["api.example.com"],
    "allow_mcp_servers": True,
    "allow_package_managers": True,
},
```